**What a Claude Tag environment is and who sets it**

An environment in Claude Tag (Claude in Slack) is an organization-shared cloud environment. It is created once and then chosen on a scope, which means a channel, a workspace, or the **Slack** page that represents the whole organization. Creating it and choosing it both take the Owner role. A channel manager, someone named on the Enterprise plan to manage settings for a specific channel, can't change that channel's environment.